**Q: IT enabled Claude in Chrome for us and I've installed the extension. How do I pair it with Claude Desktop? We use the third-party (3P) version, and I'm hunting for a connect button.**

A: Sign in to the Claude in Chrome extension with the same work account you use in Claude Desktop. Claude Desktop then connects to the extension automatically, and Claude can use that browser in your tasks and Code sessions. Each user does this sign-in for themselves.

On Windows there's one catch: the connection runs through a native messaging host that Claude Desktop registers for each user. If the browser policy `NativeMessagingUserLevelHosts` is disabled, the browser ignores that host and Claude can't use the browser until the policy is enabled.